Former role-holders in the Model Context Protocol (MCP) project keep recognition for what they contributed, but they no longer carry duties or hold privileges once they have stepped down. If they want to be active again, a shortened re-onboarding brings them back. The name for this standing is emeritus status, and its terms come from the MCP Contributor Ladder (SEP-2148, 2026-01-15), a proposal with Final status that records the design as it was accepted.